# Post-incident review: Claude returned to a channel we had removed

**Background.** Our Claude Enterprise organization manages Claude's behavior in Slack through Claude Tag, using the `anthropic_beta_claude_tag_*` resources in Anthropic's Terraform provider. These resources call the Claude Tag API, which is in beta and open to Claude Enterprise organizations only.

**What happened.** The release team asked for Claude to go quiet in their channel. An engineer destroyed the channel's `anthropic_beta_claude_tag_slack_channel` resource. Our workspace resource sets `enabled = true`, which turns Claude on in every channel that has no value of its own, and Claude was active in the channel again.

**Why it happened.** Once removed from Claude Tag, a channel gets its on or off state by inheritance, so removal gives no assurance that Claude stays away.

**What we lost.** The engineer assumed the data was safe because the channel had been set up outside Terraform and imported later. That history offers no protection. Destroying the resource removed the channel and deleted its settings, sessions, memory, and other Claude Tag data, and none of it can be brought back. Nobody had exported transcripts, and that export has to happen before the destroying `terraform apply`.

**Corrective actions.** Requests now state a goal, and the goal selects the change:

1. To silence Claude, keep the resource and set `enabled = false` in `settings`.
2. To take the channel out of Terraform while it stays in Claude Tag, use a `removed` block with `destroy = false`.
3. To remove the channel from Claude Tag, destroy the resource, accepting permanent deletion.

For the third case, the requester first lists any transcripts that must be kept and records the channel's agent ID, because that ID is how transcripts name the channel.